**I'm granting Anthropic access to my Azure Key Vault key for Claude's customer-managed encryption keys (CMEK). I assume Anthropic's client ID goes in `--assignee-object-id`. Right?**

No. That flag of `az role assignment create` takes the `id` of Anthropic's service principal in your Entra tenant. The client ID, `8635ae1a-3e5d-44e8-a4ed-e0f614466f87`, is what you use to create or look up that principal. Create it in the Azure CLI and copy the `id` field from the output:

```bash
az ad sp create --id 8635ae1a-3e5d-44e8-a4ed-e0f614466f87
```

Should that exit with an "already exists" error, fetch the value directly:

```bash
az ad sp show --id 8635ae1a-3e5d-44e8-a4ed-e0f614466f87 --query id -o tsv
```

Pass the result as `--assignee-object-id`, together with `--assignee-principal-type ServicePrincipal`, when you assign the Key Vault Crypto Service Encryption User role on the key.